A fleet-maintenance service already has a signing routine that produces `PS256` signatures. Its developer is adding Claude account login for mechanics and wonders whether that routine can authenticate the server when it asks for tokens.

`PS256` is supported. The token endpoint for signing in with Claude (in beta) lists three authentication methods: `private_key_jwt`, `client_secret_post`, and `none`. The discovery document's `token_endpoint_auth_signing_alg_values_supported` field names twelve algorithms:

```
ES256  ES384  ES512
ML-DSA-44  ML-DSA-65  ML-DSA-87
PS256  PS384  PS512
RS256  RS384  RS512
```

The service can therefore authenticate with `private_key_jwt` and keep its `PS256` routine. This list covers authentication at the token endpoint only. The ID tokens that come back have a separate and shorter list, `id_token_signing_alg_values_supported`, which holds just `ES256` and `RS256`, and an app uses one of those two.